A design studio's assistant calls an outside tool that returns exported images and documents. Wei, who builds the interface, had been fishing file references out of the tool's result text with a regular expression that broke whenever the wording changed. The tool is served over MCP (Model Context Protocol), and the app runs on the Claude Agent SDK for TypeScript. Version 0.3.257 added `tool_use_result.resourceLinks` on user messages that carry MCP tool results. The field holds the `resource_link` blocks that the tool returned, so a host application can render returned files without parsing the result text. Wei upgrades to 0.3.257 or later, deletes the regular expression, and builds the file list from `tool_use_result.resourceLinks` on those user messages.